**`ant__` on an existing tool: what is blocked and what isn't**

`ant__` at the start of an existing custom tool's name has three consequences in Claude Managed Agents (beta):

| Action | Outcome |
| --- | --- |
| Updating the agent | Accepted only if the update sends `tools` without that name |
| Starting a new session | Refused with a 400 error |
| Sessions that already exist | Not affected |

The field is spelled `Tools` in the C# and Go SDKs. Rename the tool or remove it in your next update.